Marta runs IT for a regional logistics firm and is scoping a small chat bot for her dispatchers on Zoom. Before she writes any code, she wants to know which kinds of incoming notifications her server should expect.

The partner-built Zoom plugin in Anthropic's knowledge-work-plugins GitHub repository covers this. Its Team Chat skill includes a webhook events reference for the Zoom Chatbot API. A webhook event is a request sent to the bot's server when something happens. The reference lists five common event types to handle:

- `bot_notification`
- `interactive_message_actions`
- `chat_message.submit`
- `bot_installed`
- `app_deauthorized`

Together they cover messages and commands, button clicks, form submissions, installation and removal. The reference calls these types common, so Marta uses the five as the starting outline for her handler, which is the code that receives each event and acts on it.